The support lead at a logistics-planning startup emails freight companies every week to ask whether Anthropic has accepted their applications yet, then copies the answers into a spreadsheet. A backend developer wants to replace that routine with a Python script.

Claude Platform reports the approval through the Claude API. Each freight company is an end customer that applied to Anthropic for zero data retention (ZDR) on Covered Models, and each has a user profile created by the startup. With the Python SDK, the script builds a client, retrieves the profile by ID, and reads `programs`:

```python
client = anthropic.Anthropic()

profile = client.user_profiles.retrieve(profile_id)

print(profile.programs)
```

Here `profile_id` is the ID of that company's user profile. Within `profile.programs`, the value to read is the data retention exemption's status, which is `active` once Anthropic has approved the company. The call should carry no beta whose name begins with `user-profiles-`.